Fatima teaches an evening coding class, and one student's Claude Code installation fails with an error that none of the usual troubleshooting fixes resolve. The student is about to post "it doesn't work" in a group chat.

A better place is the Claude Code GitHub repository's issue list at https://github.com/anthropics/claude-code/issues. The student looks there first for a known issue matching the install or login error. If nothing matches, they open a new issue containing three things: the operating system, the install command they ran, and the complete error output. Fatima has the student copy the whole output from the terminal. Account trouble, such as a subscription that isn't recognized, goes to Anthropic support instead.